**Q: Turning off parallel tool use vs. turning off tool calls: same option in the Python SDK? Same version?**

They are two separate features, added almost five months apart. The Anthropic Python SDK added support for disabling parallel tool use in version 0.35.0, released on 2024-10-04. Support for disabling tool calls came in version 0.49.0, released on 2025-02-28. A release from 0.35.0 through 0.48.0 has the first capability but not the second. If your application needs to disable tool calls, or needs both controls, set the minimum SDK version to 0.49.0; if it only needs to disable parallel tool use, 0.35.0 is enough.